**Can students save the example scripts?**

Marisol teaches an introductory programming course. Her lesson panel, shown inside Claude, generates practice code, and she assumes that nothing runnable can be saved, so she has been telling students to copy and paste.

Her panel is an MCP App, an MCP server's interactive UI, and it can save some scripts with `app.downloadFile` (`@modelcontextprotocol/ext-apps` 1.1.2 or later). Claude blocks only some script types. A `.py` or `.sh` file is saved once the student confirms in the **Download file** dialog, whereas a `.js` or `.bat` file is refused.

```ts
const { isError } = await app.downloadFile({
  contents: [
    {
      type: "resource",
      resource: {
        uri: "file:///exercise.py",
        text: "print('hello')\n"
      }
    }
  ]
});
```

This TypeScript call runs in the view's script, where `app` is the connected `App` instance. Marisol's Python and shell exercises can have export buttons, but her JavaScript exercises named `.js` can't.